**GitHub trigger on a Claude Code scheduled task**

A GitHub trigger starts a new session of a Claude Code cloud scheduled task (formerly a routine, in research preview) automatically when a matching event occurs on a connected repository. Pull requests and releases are examples of such repository events. Claude Code doesn't reuse sessions across events. Two updates to a pull request therefore produce two independent sessions rather than one continuing session.